A long agentic loop and a large stream of checkable outputs call for different Claude models when cost is the concern. For the loop, a model with markedly lower accuracy is a poor fit however cheap it is. For the high-volume stream, a check can catch wrong answers, so a low price per question pays off. The model with that profile is the smallest Claude model, which answered knowledge questions for a fraction of the cost of the model one tier below Claude Fable 5.1 while getting markedly fewer right.